The only return address registered for a photo-printing shop's Claude login leads to its web storefront. The connector's authorization server lives on another host, and shoppers are signing in through the live app every day.

To support sign-up from a connector, part of signing in with Claude (beta), the shop's OAuth app in the Claude Console needs a redirect URI that points to the authorization server. If a registered URI already did, nothing would need adding. Here none does, so the developer opens the app's **Settings** tab, adds the URI and clicks **Save changes**. The risk lies in the app being live: a new redirect URI can start a review, and a review can limit sign-in to test users. Ordinary shoppers could lose Claude sign-in for that period, so the developer reads up on changing a live app before saving.